A backend developer tested her example against her own account, and the snippet she is about to commit still has her access token pasted in. It also points to a folder under her home directory and to a server address that exists only on her laptop.

The maintenance checklist in the Zoom plugin's CONTRIBUTING.md (anthropics/knowledge-work-plugins, `partner-built/zoom-plugin`) is meant to be used before merging documentation or skill changes, and two of its items apply. If examples include credentials, they should reference `.env` keys rather than hardcoded values. Machine-local absolute paths and machine-specific endpoints must never be committed; the guide gives `/home/your-user/...` as an example of such a path and asks for repository-relative paths instead.

She swaps the pasted token for a reference to an `.env` key, rewrites the path relative to the repository, and removes the laptop-only address before committing.